**`tool_parameters` on tool decision events**

`tool_parameters` is a JSON string of tool-specific parameters on Claude Code's `claude_code.tool_decision` OpenTelemetry event. Turn it on with:

```bash
export OTEL_LOG_TOOL_DETAILS=1
```

Its shape matches the tool result event's, except that post-execution fields such as `git_commit_id` are left out. When `decision` is `"reject"`, this attribute shows which command was rejected. For an accepted call, the values may differ from those on `tool_result` if the permission decision rewrites the tool input via `updatedInput`.